An engineering manager at a fitness coaching company is reviewing a plan for a Mac app with built-in Zoom sessions. The plan has four separate parts, and he wants to know what that buys over putting everything in one place.

The plan follows the macOS Meeting SDK architecture guide in the partner-built Zoom plugin for Claude (anthropics/knowledge-work-plugins). It splits the app into an app shell (AppKit/Swift UI integration), a meeting coordinator (the join/start state machine), an SDK service/controller layer (the `ZoomSDK` class plus service delegates) and a backend signing/token service.

The guide gives three reasons for the split. First, it "isolates security logic from desktop client": signing and role/token policy sit in the backend service. Second, it makes controller/delegate ordering explicit. Third, it "reduces upgrade regression blast radius", meaning that when an upgrade breaks something, the damage reaches less of the app.